While drawing a dependency map for a Claude-based meeting-notes app, a site reliability engineer needs to mark how far a storage or encryption outage would spread. Twenty small clients share the company's own bucket and key, and one construction firm supplies its own.

Enterprise Frontier Safeguards (EFS) on Claude Platform gives these two arrangements different reach. A failure of the vendor's key or bucket affects every customer whose traffic uses them, so all twenty small clients belong inside that boundary on the map. A failure of a customer's key or bucket usually affects only that customer, so a broken bucket at the construction firm would normally leave the other twenty untouched. The word "usually" matters: the isolation is the typical outcome, not an absolute guarantee, and the engineer should label it that way.